**Can a plugin entry in `marketplace.json` send a `Cookie` or a custom `Host` header with its archive download?**

No. Claude Code filters the headers of every `marketplace.json` plugin entry and drops request-routing and client-identity names such as `Host`, `Cookie`, and `X-Forwarded-*`. The filter applies to the entry's static `headers` field and also to the output of its `headersHelper`, the command that prints headers as a JSON object, so generating the header from a script doesn't get around it.

Authentication names such as `Authorization` are kept. If your registry accepts a bearer token, the helper can print this, and Claude Code will send it with that entry's download:

```json
{"Authorization": "Bearer eyJhbGciOiJSUzI1NiJ9"}
```